**I'm about to delete my Claude account. My Claude Academy badges live on a different site, so they're safe, right?**

They aren't. Claude Academy has its own address, academy.claude.com, but your Academy identity is your Claude account. Deleting the Claude account also deletes your Academy data, and your completion badges go with it.

Save any badge you want to keep before you delete the account. Each badge you've earned is listed on the Your learning page, where you can open it and choose Download PDF to get a copy.